An engineering manager, Aisha, wants Claude present in the Slack channel where her team handles outages. She isn't an administrator and is unsure how much she can do without one.

Anthropic's On-Call Kit (anthropics/oncall-kit) connects through Claude Tag, which makes @Claude a member of Slack channels and is available on Claude Team and Enterprise plans. The invitation goes into the incident channel:

```
/invite @Claude
```

An Owner then attaches the read-only connections the team checked beforehand, for metrics, logs, code host, pager and alert channels.

For someone new to Claude Tag, the kit's `TAG-SETUP.md` separates what Aisha can do herself from what needs her Claude org Owner. It includes a paste-ready request message with a suggested pilot spend limit, so she can send the Owner that text and skip drafting her own.